The alert for an online tutoring service says only "Claude call failed," so whoever is paged has to grep exception logs to learn whether it was throttling or a network fault. The `anthropic` SDK's OpenTelemetry spans (beta) already record the cause. A span's status is OK when the call returned and ERROR when it raised. On an ERROR span, the `error.type` attribute says why, in one of three forms:

- an API error type, such as `rate_limit_error` or `overloaded_error`
- an HTTP status, such as `502`
- `connection_error` or `client_timeout_error` for transport failures

The team can filter `anthropic.messages.create` spans to status ERROR and group them by `error.type`, which separates rate limiting from overload, and both from timeouts and connection problems.